**My agent's workflow run was created, and the very next status I received was idle, not running. Did I lose an event?**

Probably not. In Claude Managed Agents (beta), a dynamic workflow run that is idle from the start might get `workflow_run.status_idle` first, ahead of any `workflow_run.status_running`. Idle is the name of the paused state.

The `workflow_run.status_running` event, whose payload is the `workflow_run_id`, means the run is running. It goes out when the run starts to execute, and that moment can come a while after `workflow_run.created`. A client should therefore accept two situations as normal: a gap between creation and the first running event, and an idle event as the first status it sees for a run.